Setting `temperature`, `top_p`, or `top_k` to a non-default value in a request to Claude Sonnet 4.6 has a possible side effect: the output might lack Anthropic's text watermark. Claude Sonnet 4.6 is one of three models that gained the watermark on November 3, 2026, together with Claude Opus 4.7 and Claude Mythos 5. For all three, watermarking applies on the supported platforms listed in the help article "How Claude marks AI-generated content."